**"Over-trusting a model judge"**

"Over-trusting a model judge" is a failure mode in evals of Claude-powered applications. A model judge, or LLM grader, is a language model that scores the app's outputs. Such graders are convenient and usually reasonable, which makes their two weaknesses easy to forget: they can be gamed, and they can fixate on surface features. Two safeguards apply. Graded examples are always shown to the user before a rubric is locked in, and a programmatic check is preferred wherever one exists.